**Keeping Claude Code plugin dependencies intact**

When one enabled plugin relies on another, Claude Code will not let the one being relied on be switched off. The attempt is refused, and a disable-chain hint appears that can be copied and pasted. In the other direction, switching a plugin on also force-enables its transitive dependencies. This plugin dependency enforcement was added in version 2.1.143 and applies to these two commands:

```bash
claude plugin disable
claude plugin enable
```